**Q: I'm told we need our own storage for Enterprise Frontier Safeguards, but the Claude API eligibility tables say "not stored". Which one is right?**

Both are. Under Enterprise Frontier Safeguards zero data retention (EFS ZDR, currently in beta), "not stored" describes Anthropic's side: Anthropic doesn't store the data. Sealed Safety Data goes to storage that belongs to you, the customer.

Two limits matter when you read the EFS ZDR ratings. They cover `api.anthropic.com` only, so don't apply them to Claude reached some other way. And EFS ZDR applies once your EFS setup has taken effect, so a "Yes" in the tables doesn't give you EFS ZDR treatment before that point.